Christopher Minge, CTO of Vulcan Technologies, described how Claude Code changed his thinking about engineering in Anthropic's November 2025 article on YC startups. "It feels a little bit like I have a co-worker at Google who I'm giving all of my ideas and tasks to, and they make mistakes frequently, but my role is delegating to several Claude Code instances and getting good at checking for common mistakes and communicating ideas effectively," he said.